An office manager hands a task to an AI agent and notices that it does not answer at once. It works through several steps, and she wants to know what it is doing and what makes it stop.

Anthropic's guide "Building effective AI agents" describes this as a single-agent system, in which the agent runs in a continuous loop: it perceives the environment, decides its next steps and acts toward a goal. The interaction typically goes as follows:

1. A user gives the agent a task.
2. The agent forms a plan, takes actions with the tools available to it, observes the results and adjusts its approach based on feedback.
3. It repeats the cycle until the task is done or a stopping condition is reached.

The guide's example of such a condition is "pause here for human review," which would let the manager look at the work.